To leave an optional setting out of a request, a developer patching the Anthropic Ruby SDK sets it to `nil` in an overrides hash and merges that hash in. The request still carries the key, with the value `null`. CLAUDE.md in `anthropics/anthropic-sdk-ruby` explains the cause: `BaseModel#to_h` and request hashes keep a key if it was ever set, so an explicitly assigned `nil` serializes as `null`, and the API treats `null` differently from an omitted key.

The remedy has two parts. Hashes should be built without the keys that aren't meant to be sent, and overrides should be applied delete-on-nil rather than with `Hash#merge`:

```ruby
overrides.each do |key, value|
  value.nil? ? params.delete(key) : params[key] = value
end
```

With that loop, a `nil` override removes the key from the request.